**A 400 error names a server tool I never run myself. What did I do?**

*My results are first in the array and a short note follows them, same as always.*

The note is the likely cause. Server tools run on the Claude API's side, and one assistant turn can call both your client tool and a server tool whose result block hasn't arrived yet. In that situation your `user` reply must consist of `tool_result` blocks only. Text after the results ends the turn early, and when Claude called the server tool directly, the request fails with a 400 error naming the unresolved server tool. Look for a `server_tool_use` block with no result block in the response; if there is one, drop the text and keep the same `tools` array.